**Someone mentioned an "Excel analogy" from Epic's Seth Hain about AI at work. What was it?**

Seth Hain, SVP of R&D at the healthcare technology company Epic, used it while advising enterprise leaders at Anthropic's "The Briefing: Enterprise Agents." He asked listeners to imagine a hypothetical organization that says, "We don't really give Excel out to our employees—we don't trust that they have enough understanding of math and stats to be able to use it to analyze data, so we don't provide it to them." Hain said he thought everybody would agree this was not a recipe for long-term success, and that "The same goes for AI." The comparison supported his advice to remove unnecessary roadblocks from governance processes.